Before a briefing goes to her director, a policy analyst at a transport agency has to confirm that each claim in it rests on published research. She drafted parts of it with Claude's help, and she needs a way to trace statements back to studies.

Wiley Scholar Gateway is a connector in the Claude marketplace that is meant for this kind of check. According to its listing, it lets users verify that claims are backed by sourced research, "ensuring your Claude-assisted research meets professional research standards."

The listing ties this to how the connector works: it searches current literature from Wiley journals and returns evidence-backed answers with complete source metadata, verifiable citations and DOI links. The analyst does the verifying herself, by following a citation's DOI link to the peer-reviewed article and comparing it with the sentence in her briefing.